Offering a user a single choice among labeled options through the AskUserQuestion tool takes four fields per question: the `question` text, a `header`, `multiSelect` set to false, and an `options` array of `label` and `description` pairs.

```json
{
  "question": "Validation mode?",
  "header": "Mode",
  "multiSelect": false,
  "options": [
    {
      "label": "Strict",
      "description": "Maximum validation and security checks"
    },
    {
      "label": "Standard",
      "description": "Balanced validation (recommended)"
    },
    {
      "label": "Lenient",
      "description": "Minimal validation only"
    }
  ]
}
```

Objects of this shape sit in a `questions` array inside one outer JSON object. That is how the input is built in `create-settings-command.md`, the example Claude Code command in Anthropic's plugin-dev toolkit.